**`OTEL_EXPORTER_OTLP_METRICS_TEMPORALITY_PREFERENCE`**

`OTEL_EXPORTER_OTLP_METRICS_TEMPORALITY_PREFERENCE` controls whether Claude Code exports delta or cumulative metrics. Delta is the default, and the Claude apps gateway relays those metrics to its `telemetry.forward_to` destinations without converting them. Set the variable to `cumulative` if your collector accepts only cumulative metrics. For terminal sessions it belongs in the `env` block under a gateway policy's `cli` or `code` key:

```yaml
cli:
  env:
    OTEL_EXPORTER_OTLP_METRICS_TEMPORALITY_PREFERENCE: cumulative
```